To trace Claude's activity in a tool's logs and to revoke its access without affecting any person, an organization using Claude Tag in Slack keeps Claude's identity separate. Claude gets an email address, joins the tool as a member, has an API key created while signed in as Claude, and that key is added as a connector. Complete the whole sequence for one tool, then move on to another. The result is an account of Claude's own in each tool, with GitHub as the exception, since it uses the Claude GitHub App.